# Reference: tools and record updates in Common Room call-prep follow-up

After a call, the call-prep skill in the Common Room plugin for Claude uses three tools.

| Tool | Post-call use |
|---|---|
| commonroom_list_objects | Look up each external attendee by email; look up existing tags (objectType Tag) for reuse |
| commonroom_create_object | Save an attendee who was not found (offered to the seller); create activities; create a missing tag (objectType Tag, entityType contact) |
| commonroom_update_object | Apply role tags such as "Champion" |

Activities are proposed per attendee, for external attendees only and never for the seller's teammates. The type depends on what happened.

| Event | Activity type |
|---|---|
| Demo | UserInputAttendedDemoAdded |
| Other meeting | UserInputAttendedMeetingAdded |
| Next meeting booked | UserInputBookedMeetingAdded |
| Product feedback | UserInputProvidedProductFeedbackAdded |
| Feature request | UserInputSubmittedFeatureRequestAdded |

Each activity's body is one or two sentences drawn from the call's transcript, recording or notes, and its occurredAt value is the meeting time.

Alongside the activities, the skill proposes a single note on the organization. The note holds a summary, the objections, and next steps with owners and dates. For role tags, an existing tag is reused, and a new one is created only when the needed tag is missing.

All proposals are grouped by record, and nothing is written to Common Room without the seller's approval, given once per group. Claude is then to report what was written and anything rejected, along with the reason. The step ends with an offer of a follow-up email through the compose-outreach skill or of adding the attendees to a segment.